Two engineering groups at the same company are each proposing their own way of adopting AI coding tools, and a program manager needs to know who settles priorities. In the rollout described by Anthropic's "The path to an AI-native SDLC" (December 17, 2026), that person is the executive sponsor for engineering, security and assurance. The sponsor is the directly responsible individual (DRI) for priorities and agrees to one approach for all teams. The role is one of several owners the article says most organizations need, alongside a product owner, a tech lead, a security lead, a platform engineer and a release or change manager. The program manager would take the two proposals to the executive sponsor, whose role covers agreeing to a single approach.